Whether setup of the law-student plugin begins, resumes or is skipped depends on the state of its config file, `~/.claude/plugins/config/claude-for-legal/law-student/CLAUDE.md`. A fully populated file means skipping unless `--redo` is passed, and a missing one means a new interview. The comment `<!-- SETUP PAUSED AT: -->` prompts an offer to pick up at the part it marks. `[PLACEHOLDER]` markers without that comment show an unfinished template, so the student may start fresh or continue from the first placeholders. These rules belong to the `cold-start-interview` skill in Anthropic's claude-for-legal repository.